Reused Helm values need three edits before they suit the replacement for a compromised Claude Enterprise MCP tunnel. The window for them opens once the Owner has created the new tunnel and closes at install time. The new tunnel's ID goes in `tunnel.id`, its domain goes in `tunnel.domain`, and the new connect token's Secret goes in `tunnel.connectTokenSecret`.